**Q: I assumed the initiating-coverage skill always adds a premium over the peer multiple for the company under coverage. Does it?**

No. The Task 3 valuation workflow in Anthropic's anthropics/financial-services repository tells Claude to justify any premium or discount, meaning any move above or below the peer multiple. Claude compares the target's revenue growth and EBITDA margin with the peer medians and also considers the target's market position. In the workflow's made-up example, the target grows 17% against a peer median of 17%, and its EBITDA margin of 23% matches the peer median of 23%. Both measures are marked in-line, and the stated conclusion is to "Apply median multiple (no adjustment)".